The header value `managed-agents-2026-04-01` identifies the Claude Managed Agents beta.

```text
managed-agents-2026-04-01
```

Managed Agents has beta status on each of the four platforms that support it: the Claude API, Amazon Bedrock, Claude Platform on AWS, and Claude Models on Google Cloud (Anthropic managed). The status is the same across all four.